Before a client call, a bookkeeper named Rosa tries to sign in to her Claude account and sees only "There was an error logging you in." The message gives no reason. She works from a café with a VPN switched on, and her browser has an ad blocker and a coupon extension running.

For a generic Claude login error like this one, there are three troubleshooting steps. First, she should make sure she is not using a VPN when accessing Claude. Second, she should disable any browser extensions that are currently active. Third, she should clear the browser's cache and cookies. Rosa turns off the VPN, disables both extensions, clears the cache and cookies, and tries again. If the error still appears after those steps, the next move is to check the Claude status page at status.claude.com for active incidents.